A patent search tool shows a "typing" indicator after each user question and raises an error if no answer appears within ten seconds. During long searches the error fires often, though nothing has failed.

The tool uses Claude Managed Agents with async tools (beta, header `managed-agents-2026-04-01`), where a `user.message` sent while scripts are open has no fixed reply time. The agent can read it and respond before its scripts end. It can also read the message later, and its reply might wait until a script gives output. Sometimes no reply is visible at all: when the agent starts a script or a wait in the same response, the text might never reach the client as an `agent.message` event. The interface should mark the question as sent, without treating a late or missing `agent.message` as a fault.